**Q: I'm about to run `/design-handoff` for the first time. Would it help to tell it what framework we use, and is there anything else worth including?**

It would help, and it's one of three tips given by the `design-handoff` skill in the design plugin of Anthropic's anthropics/knowledge-work-plugins repository. Specifying the tech stack, with a line like "We use React + Tailwind", helps Claude give relevant implementation notes. Another tip is to share the Figma link, so that exact measurements, tokens and component info can be pulled. The remaining tip is to mention edge cases: a question such as "What happens with 100 items?" helps Claude spec boundary conditions.